A scrum master at a property management software company keeps seeing a backlog card that says only "implement error handling." Nobody picks it up, because nobody can tell what finishing it would mean.

Anthropic's October 27, 2025 article "How to integrate APIs seamlessly" uses that exact phrase as its example of a vague task and shows a specific replacement: "add exponential backoff for 429 responses with jitter to prevent thundering herd." A 429 response signals that a rate limit was hit. Exponential backoff lengthens the wait after each failed attempt, and jitter varies that wait so clients don't retry together. A thundering herd is many clients retrying at the same moment. The article says a team gets action items of this kind by pasting API documentation into Claude, or using web search, and asking for "integration risks ranked by likelihood."